**How far does the schema in `output_config.format` reach? Everything Claude generates during the turn?**

Only Claude's direct output. With JSON outputs on the Claude API, the response schema leaves three things untouched: tool calls, tool results and thinking (the model's reasoning). In practice, a model such as `claude-opus-5-6` can think freely about a hard problem and still deliver schema-shaped JSON in its final response.

The flip side is that this schema does nothing for the inputs Claude passes to your tools. If those need to be valid, use the other structured outputs feature, strict tool use, by setting `strict: true` on the tool. It guarantees schema validation on tool names and inputs.